A developer at a mountain resort operator gave his Claude request checker an internal deadline equal to the timeout that the administrator had configured. Verdicts that finished just under that deadline still counted as late.

His checker is an AI security server for Inference hooks, a Claude Enterprise feature. The verdict timeout doesn't start when his handler starts. It covers the connection, the TLS handshake, the request and the response. When a connection attempt fails and Anthropic makes its single retry, that retry spends what remains of the same budget and gets no fresh one.

File frames, which carry upload checks, follow their own **File verdict timeout (ms)**, and it includes the time taken to send the frame. A large frame crossing the resort's slow link can time out for that reason alone. His internal deadline needs to sit below the configured timeout, leaving room for the network.